**First time building my own skill for Claude Managed Agents. What are the steps from an empty folder to something an agent can use?**

There are three. First, create a directory with a `SKILL.md` file in it, along with any supporting files the skill needs. Second, upload that directory to your workspace, either as a zip archive or as individual files. The bundle goes directly to the Skills API; the Files API plays no part in it. Third, keep the `skill_*` ID from the response, since that is how you reference the skill when attaching it in an agent's `skills` array with `type` set to `custom`.

Skills in Claude Managed Agents are in beta. These steps don't apply on Amazon Bedrock, where agents get skills from folders without the Skills API.